Kwame leads a small game studio. He added this to the project's `.claude/settings.json` so that everyone's Claude Code sessions would begin by asking before changes:

```json
{
  "permissions": {
    "defaultMode": "default"
  }
}
```

Teammates who start Claude Code in a terminal get Manual mode, whose config value is `default`. An artist using the VS Code extension doesn't, and moving the value to `.claude/settings.local.json` changes nothing.

The cause is that the Claude Code VS Code extension never reads a project's `.claude/settings.json` or `.claude/settings.local.json` when it chooses the starting permission mode, the mode that sets what Claude may do without asking. The artist should set `claudeCode.initialPermissionMode` to `default` in her VS Code user or remote settings, which the extension checks first. She could also pick Manual from the mode indicator at the bottom of the prompt box, since the extension remembers that choice for new conversations when the setting is unset.